**The `tool_result` restriction and its three triggers**

`tool_result` is the sole block type allowed in the next `user` message on the Claude Messages API while any of these is unfinished:

- a server tool call
- an MCP connector call
- a run of Claude's code from programmatic tool calling

An application that uses async tools should therefore store whatever the user writes in that period. The text can be sent once a response leaves none of the three unfinished.